# Comparison: Where Claude Code 2.1.354 Moved to Opus 5.6 and Sonnet 5.6

Anthropic's coding tool Claude Code did not switch every plan and provider to Claude Opus 5.6 and Claude Sonnet 5.6 in the same way. The table shows the position as of version 2.1.354.

| Where | What 2.1.354 did | What to do |
|---|---|---|
| Enterprise plans | Left both models off at first, with the default on Opus 5.5 for the time being | An admin can turn them on; `opus`, `sonnet` and saved 5.5 picks then use them |
| Claude apps gateway | Stayed on the 5.5 models; `auto_include_builtin_models` omits both 5.6 models | They are refused until an admin lists them under `models` |
| Google Cloud's Agent Platform and most Amazon Bedrock regions | Changed Opus and Sonnet to 5.6 | Requests fail or hang with no quota: set `ANTHROPIC_DEFAULT_OPUS_MODEL` and `ANTHROPIC_DEFAULT_SONNET_MODEL` |
| Bedrock in the EU, Japan and Australia | Stayed on an older Opus and Sonnet while no 5.6 profile exists there | `ANTHROPIC_BEDROCK_REGION_PREFIX=global` moves all models to global profiles |
| Microsoft Foundry | Made Sonnet 5.6 the default model | Deploy `claude-sonnet-5-6`, or set `ANTHROPIC_DEFAULT_SONNET_MODEL` to a model you have deployed |

On Bedrock, a full model ID like `claude-opus-5-6` can be sent to the `global.` profile if the region lacks one. Mapping it to a regional profile in `modelOverrides` keeps it in the region.

Fast mode varies by provider too. The release added it for Opus 5.6 on Google Cloud's Agent Platform (Vertex) and Claude Models on Google Cloud (Anthropic managed). Wherever Opus 5.6 can't run fast, new terminal and VS Code sessions that have fast mode on remain on Opus 5.5 until the user picks Opus 5.6 in the model menu.